**I need a one-slide summary for my manager: EFS vs. Anthropic managed vs. Legacy ZDR. What goes on it?**

Compare them on model access, monitoring, and where Sealed Safety Data (encrypted prompts, responses, and model reasoning) ends up.

- **Enterprise Frontier Safeguards (EFS):** This is Zero Data Retention (ZDR), in beta for eligible organizations. It offers Claude's most capable models, Anthropic runs automated safety monitoring, and the data goes to your bucket in your cloud account.
- **Anthropic managed:** This is the default. It also offers Claude's most capable models and automated safety monitoring run by Anthropic, but the data sits in Anthropic-managed storage.
- **Legacy ZDR:** Model and capability access is limited, there is no automated safety monitoring, and Sealed Safety Data isn't retained.